Helena by Enrich Labs, a Claude marketplace plugin that connects Claude to an autonomous AI marketing agent, covers paid advertising on three platforms: Google Ads, Meta and TikTok Ads. According to its listing, Helena analyzes ad performance. It also launches, manages and optimizes campaigns on those platforms, with the condition that it takes these actions when requested.